After an administrator adds a permission to the app that links Claude Code with GitHub Enterprise Server (GHES), an installation may still hold only the earlier permission set. The cause is a pending approval: GitHub requests consent from an owner of every installation, and nothing changes for that installation before the owner accepts. This approval step is part of updating an existing GitHub App, which is done in the app's own settings on the GHES instance whenever required permissions or webhook events are missing. The GHES connection is offered on Claude Team and Enterprise plans.